**Our harness has carried the line "After every 3 tool calls, summarize progress" for ages, because long runs go silent without it. Surely we still need that on Claude Sonnet 5?**

You may not, so try taking it out. Claude Sonnet 5 reports to the user regularly over the course of long agentic traces (extended runs with many tool calls), and those updates are of higher quality. Scaffolding whose only job is to force interim status messages, such as the line you quote, is therefore a candidate for removal. Delete it, run a few of your typical long tasks on Claude Sonnet 5, and read the updates that the model writes unprompted. If their length or contents don't suit your users, describe the updates you want in the prompt and include examples.